**Level 2 summary indexing: recorded scores in the Claude Cookbook RAG guide**

Summary indexing is the Level 2 pipeline in the Claude Cookbook's Retrieval Augmented Generation (RAG) guide, published July 2, 2024. In the recorded run, Claude 3 Haiku generated the answers and Claude 3.5 Sonnet judged them across 100 questions. The pipeline scored average precision 0.4533, average recall 0.7142, average Mean Reciprocal Rank (MRR) 0.7733, average F1 0.5546 and end-to-end accuracy 0.79. These are results from that one run, and re-running the evaluation on current models is expected to give different absolute values.